Contracts at Bilal's company are scattered. Renewal dates live in one system, signed copies in another, drafts in a document store, and deal files in a data room. As contracts manager, he wants to know what Anthropic's Claude for Legal plugins can reach.

For `commercial-legal`, the Ironclad connector reads the contract register, renewal dates and clauses, and DocuSign / DocuSign CLM supplies envelope status, executed contracts and CLM metadata. Two more connectors serve both `commercial-legal` and `corporate-legal`: iManage reads matter workspaces and document versions from the DMS (the document management system), and Definely provides in-document drafting and defined-terms checks. All four need a customer subscription, with the company's own account and API key.

The deal files are handled by Box, which reads files and folders in VDRs and matter rooms for `corporate-legal` from the user's own tenant.